# Troubleshooting: getting started with EFS on Claude Platform on AWS or Google Cloud

These entries apply to Enterprise Frontier Safeguards (EFS) on two platforms: Claude Models on Google Cloud (Anthropic managed) and Claude Platform on AWS.

**"We're an approved company. How do we request access to EFS?"**
You don't have to. On these two platforms, an approved company can skip the access request and go on to setup for offering EFS to its customers.

**"We accepted the terms, but we don't know what comes next."**
Your Anthropic account team provides the remaining setup steps, so ask the team for them. Wait to begin until the team confirms that your organization can offer EFS to your customers.

**"We want EFS for our own engineers, and we started in the Verification Portal."**
The portal is the wrong channel for this case. When the goal is EFS for your own team's work in an internal organization, contact the account team instead.

**"We need the eligibility list for onboarding customers. Where do we download it?"**
Check which organization you're making the API call from. The download comes from a Claude Platform organization, and that organization must both be approved to offer EFS and have accepted the EFS terms. If you have no such organization, ask the account team, which can send the list as a file.